Members of a coworking space spend credits on meeting rooms, with peak multipliers and rollover from last month. A developer sends each balance question to Claude Sonnet 5.5 with no tools attached, using the fast configuration copied from the company's booking agent:

```text
thinking: {"type": "between_tools"}
```

Balances came back wrong too often, so he added "Think the problem through before you answer." to the system prompt. Nothing changed.

`between_tools` is the Claude API setting that runs Claude Sonnet 5.5 without up-front thinking. In a request without tools, the model answers without thinking first, accuracy on multi-step tasks is lower, and the added line has no effect. These requests belong on adaptive thinking, which lets the model think before it answers. Under adaptive thinking, that same line at the end of the system prompt makes Claude Sonnet 5.5 think first more often.